**Maximizing enterprise AI adoption**

Maximizing how widely enterprises adopt AI, and driving what he called unparalleled return on customers' AI investments, is the goal Stephen O'Brien set out in an Anthropic customer case study. He said working with Anthropic is essential to it. The company he spoke for, as its Product lead, is Tines, which he positioned as a core solution for businesses seeking to harness AI's full power.